Operational research, learning work, and the analysis of qualitative datasets are the kinds of data learning that Prosper Global's humanitarian work depends on, according to Nayid Orozco, who manages AI solutions and delivery there. A tool strong in those three areas fits the goal of getting the sector to learn from what it does. Orozco told Anthropic that Claude in particular has these strengths and is well suited to that goal.